**Q: Anthropic SDK languages for Claude on Vertex AI?**

For calling Claude on Google Cloud's Vertex AI, Anthropic provides official SDKs in Python, TypeScript, Go, and Ruby. An SDK in this setup is the library your server uses to send requests to Vertex AI and receive Claude's responses.

Anthropic's SDKs are not the only route: a server can also reach Claude on Vertex AI through Google's official Vertex SDKs or through a plain HTTP request. Run the SDK on your own server rather than in client-side code. That applies to TypeScript too, since requests need secret credentials and anything in client code is visible to anyone.